**Q: Microsoft Foundry or Bedrock: can Claude think before answering there, and through which API?**

Yes on both, through the Messages API. Thinking is the feature that lets Claude work through a problem before it writes the answer. Four platforms offer it for all models by way of the Messages API:

- Amazon Bedrock
- Amazon Bedrock (bedrock-runtime)
- Claude Models on Google Cloud (Google managed)
- Microsoft Foundry

The Messages API is the only API listed for thinking on these four. Managed Agents is listed for thinking on a different group: the Claude API, Claude Platform on AWS, and Claude Models on Google Cloud (Anthropic managed). Availability on all models doesn't mean uniform settings, since the default and the accepted `thinking` values depend on the model.